Claude Managed Agents has beta status, with the beta header `managed-agents-2026-04-01`, on each platform that offers it: the Claude API, Claude Platform on AWS and Claude Models on Google Cloud (Anthropic managed). The feature is not eligible for zero data retention (ZDR), with one exception for self-hosted Managed Agents under Legacy ZDR. Its sessions are stateful resources, and their transcripts persist until you delete them.